Between meetings, a product manager named Bea typed a request for a summary into the Slack thread that feeds her Claude Code session. She wrote it herself, yet she received a notice rather than a summary.

Claude Code's `/recap` runs only on your own input. A request relayed from a Slack, Teams, or project thread, or sent by a cloud scheduled task or another program, gets this notice:

```text
/recap only runs when you ask for it yourself in this session: from the terminal, the Claude app or claude.ai/code, or over Remote Control. A message relayed from Slack, Teams or a project thread, or sent by a scheduled task or another program, can't request it.
```

Being the author doesn't help Bea, because Claude Code can't tell that a relayed message came from the person whose account runs the session. She needs to open the session and run `/recap` there.